An infrastructure engineer assumes that one command will bring up Claude apps gateway on ECS Fargate, container image included. With the Terraform module in `examples/gateway/aws/terraform` of anthropics/claude-code, it takes two passes.

The module creates the ECR repository that stores the image, but it does not build or push the image. After `terraform init`, she creates only the repository, puts the image in it herself, and then applies everything else:

```bash
terraform init

# 1. Create just the ECR repository (the -target warning is expected):
terraform apply -target=aws_ecr_repository.repo

# 2. Build and push the image.

# 3. Full apply:
terraform apply
```

Terraform prints a warning about `-target` in the first pass, and that warning is expected. Before the full apply, she sets `image_tag` in `terraform.tfvars` to the tag that she pushed.